**Turn-by-turn trace: where the cache breakpoints sit in a Claude API coding agent**

A coding agent on the Claude API sends this caching configuration with every request, on a model and platform that support automatic caching:

```json
"cache_control": {"type": "ephemeral"},
"system": [
  {"type": "text", "text": "<static agent instructions>", "cache_control": {"type": "ephemeral"}}
]
```

The first field, at the top level of the request, turns on automatic caching. The second is an explicit marker on the last block of the static system prefix. A breakpoint is the point up to which the prompt prefix is cached, and these two fields use 2 of the 4 available slots. Both last 5 minutes by default; the top-level field would also accept `ttl: "1h"`.

**Request 1.** The user describes a bug. The explicit breakpoint follows the system text, and the automatic one lands on the last cacheable block of the user's message.

**Request 2.** The history has grown. The explicit breakpoint has not moved, while the automatic one has advanced to the new last cacheable block without any code tracking it. This self-advancing placement makes automatic caching the sensible default for multi-turn conversations.

**Request 3.** The turn adds 12 consecutive `tool_use` blocks and then 12 consecutive `tool_result` blocks. Each run collapses to one position, so these 24 blocks count as 2 positions.

**Request 4.** A single turn appends more than 20 positions even after collapsing. The lookback window for finding an earlier entry covers 20 blocks, so the previous conversation entry can be missed. Turns of this size call for explicit breakpoints.

Request 4 also shows the value of the system marker. Whatever happens in `messages`, the expensive shared prefix keeps a guaranteed read point.